Tenable Hexa AI uses Claude Mythos to apply adversarial reasoning against a customer's vulnerability scan data. The purpose is to discover vulnerability chains that are viable in that customer's own environment. Each chain it finds comes with evidence and with a fix that breaks the chain. The product's Claude Marketplace listing heads this capability "Apply frontier AI reasoning".